**The browser use tool's allowlist has two enforcement points**

A domain allowlist for the Claude API's browser use tool (`browser_toolset_20260801`) names the hosts that the browser may reach. Apply it twice. The first point is the network layer, where the restriction is enforced. The second is your handler for `navigate`, the member tool that loads URLs, which re-checks the host after redirects. Both controls live in your environment, because your application runs the browser and the API doesn't filter the URLs Claude opens.